# Decision guide: main session, fresh subagent, or fork in Claude Code

A subagent in Claude Code runs its own loop apart from your main session and returns a summary. Either you or Claude can spawn one on demand for a task. The choice of where to run a piece of work depends on what that work needs to know.

**The task doesn't need your full conversation.** Use a subagent. Its context is isolated from the main session, so the work does not bloat that session. It begins with fresh context that includes:

* its own system prompt
* the full content of any skills named in its `skills:` field
* CLAUDE.md (the persistent instruction files) and git status
* whatever context the lead agent puts in the prompt

**The task depends on what has already been discussed.** Consider a fork. For this kind of subagent, Claude Code loads the parent's conversation so far, the parent's system prompt, and its tools in place of fresh context.

**The task relies on project conventions.** Check which agent will do it, because two exceptions change the starting context:

| Agent | Starts without |
| - | - |
| Built-in Explore and Plan agents | CLAUDE.md and git status |
| An agent whose definition sets `omitClaudeMd` | User, project, and local CLAUDE.md files |

As an example, a security check across a repository needs the code and the team's rules but little of your earlier discussion, so a fresh subagent fits. Trying an alternative to a design you have spent an hour discussing depends on that history, which a fork carries with it.